Pre-matter research, not matter work product, is the status assigned to a timeline built from an ad-hoc set of documents with no matter slug attached, and it should not be filed as though it were the latter. A run of this kind does not have to pass the conflicts gate, the check that a matter appears in `_log.yaml` after intake. The exemption and its warning belong to the `--documents` mode of Anthropic's `/chronology` skill, found in the litigation-legal plugin of the claude-for-legal GitHub repository.